**Does `/update-config` still eat most of my context in VS Code?**

*I stopped using it because it took something like 120,000 tokens every time. Has anyone seen it get better?*

It got much smaller. Your figure matches the older behavior, which Claude Code 2.1.359 changed on January 5, 2027. That release cut the context that the `/update-config` command uses to about 14,000 tokens, down from 120,000. The reduction was reported for two places: the desktop app and VS Code. Since you work in VS Code, it applies to you once you're on 2.1.359, and far more of the conversation's context stays free for your own work.